The inventor of Claude Code, according to Anthropic's page for the webinar "Claude Code for Service Delivery", is Boris Cherny. That same page also names him the product's founder when it tells professional services delivery teams that they can hear the latest from him during the Q&A. In the speaker list, Cherny appears with the role "Head of Claude Code @ Anthropic".